For scientists who want each step of their research traced, from data wrangling through to publication, Anthropic offers an app that does so while running analyses and searching databases. Anthropic says the artifacts it produces are auditable, that access to computing resources is flexible, and that commonly used research tools are integrated. Described as an AI workbench for scientists, the app is called Claude Science.